**Q: So if I understand it, creating a conversation in Zoom Revenue Accelerator takes one scope however I point to the recording, but uploading a file takes another?**

You have it right, according to the granular scopes reference in the Zoom plugin, a partner-built Claude plugin in Anthropic's knowledge-work-plugins repository. Adding a conversation uses the OAuth scope `zra:write:conversation` or `zra:write:conversation:admin`, and this applies both to the endpoint that takes a file ID or download URL and to the one that takes a meeting record URL or meeting UUID. The file upload endpoints use `zra:write:file` or `zra:write:file:admin` instead. Three endpoints fall in that group: "Upload IQ file", "Upload iq multipart file" and "Initiate and complete a multipart upload".